**I spend a lot of time writing project updates for leadership. Can Asana draft those, and would a draft flag problems or just recap progress?**

Asana AI has a feature for this called Smart status, and it does flag problems. As described in Anthropic's customer story on Asana, Smart status uses Claude to automatically draft status updates that identify risks, roadblocks and open questions. Its scope covers projects, portfolios and goals, so it is not limited to a single project. The story counts automated status updates among the smart features through which Claude's capabilities in Asana AI keep teams aligned and accountable.